A freelance developer named Tobias is sketching a small server that a customer would host itself, and he wants its layout to match what Anthropic's anthropics/healthcare repository expects. He needs to know how such a package gets started and how a plugin finds it.

The README of the repository's top-level `servers/` directory, which is meant for customer-hosted MCP (Model Context Protocol) server source, answers both questions. Packages there follow the `modelcontextprotocol/servers` convention. First, a package is runnable via `npx` or `uvx`. Second, a plugin points to it by `command` in the plugin's `.mcp.json` file.

For Tobias, that means making the server launchable with one of those two runners and having the plugin's `.mcp.json` reference it through `command`. He won't find a sample to copy in `servers/`, because its README says there is nothing in the directory yet.